To watch a Claude Managed Agents session on Amazon Bedrock as it unfolds, a client opens a connection that returns server-sent events such as user messages, agent messages, tool calls and status changes. The client puts the session's ID into the request path in place of `{session_id}`. This beta operation of the Claude API is called Stream Events, and it is a GET request to `/anthropic/v1/sessions/{session_id}/events/stream`.